A second packaging line is being commissioned next month, and the controls technician needs a place to store its measurements, with each signal labeled properly. He has also noticed that an older signal carries the wrong unit.

In the Timebase Historian plugin for Claude, the manage-tags skill handles both tasks. It creates datasets and adds or edits tags in the Timebase Historian, a time series historian where tags are held inside datasets.

For the new line, manage-tags can create a new dataset with its retention and then add new tags, each with its data type, description and units. For the older signal, the skill covers changes to an existing tag's details. Entering time-series values into tags is a separate job, which the plugin assigns to its write-values skill; manage-tags deals with the datasets and tags themselves.